**I assume I'll need to run some package install before working on anthropics/claude-tag-plugins, like most repos. Right?**

No. The claude-tag-plugins repository, which holds Anthropic's service plugins for @claude, needs no package manager setup at all. Its only runtime dependencies are two command-line tools, `curl` and `jq`, and they are there for the bundled scripts. With those two available, setup is a clone and a change of directory:

```sh
git clone https://github.com/anthropics/claude-tag-plugins.git
cd claude-tag-plugins
```

After those two commands, the repository's CONTRIBUTING.md considers you ready to work.